Workflow agents are the agents that a dynamic workflow script starts on a self-hosted Claude Managed Agents server. Dynamic workflows are a beta feature in which a session's agent writes such a script for a large task. The started agents run as threads of the same session. When the script defines an agent, that agent has the tools, credentials, and permission policies of the session's agent.